A general counsel's small team fields a steady queue of asks from other departments: review this, approve that, answer a question about a clause. She wants to know whether Claude could help her handle that queue, and what it would have to work with.

The LinkSquares plugin on the Claude marketplace lists managing legal requests among its functions, and four of its tools are named for legal requests. Two of them, `list_legal_requests` and `show_legal_request`, carry names about listing and showing requests. The other two, `legal_request_action` and `legal_request_comment`, carry names about acting on a request and commenting on it. These four sit among the plugin's 14 tools, and the listing says LinkSquares lets users take action on legal work without switching applications, which is what the counsel's team is after.